Hana is prototyping in a notebook and needs somewhere to keep numeric representations of her labeled tickets so she can look up similar ones. The Claude Cookbook guide "Classification with Claude" builds a simple Python class, `VectorDB`, for embedding storage and similarity search with VoyageAI's embedding models.

```python
import os
import voyageai

class VectorDB:
    def __init__(self, api_key=None):
        if api_key is None:
            api_key = os.getenv("VOYAGE_API_KEY")
        self.client = voyageai.Client(api_key=api_key)
        self.embeddings = []
        self.metadata = []
        self.query_cache = {}
        self.db_path = "./data/vector_db.pkl"
```

When Hana passes no key, the constructor reads the `VOYAGE_API_KEY` environment variable and creates a `voyageai.Client` with it. The object holds a list of embeddings, a list of metadata, and a dictionary that caches query embeddings. Its database path is `./data/vector_db.pkl`. The examples it retrieves go into the classification prompt for Claude.